Rate limits on the Claude API include refused requests. When a safety classifier declines a request and the response comes back with `stop_reason: "refusal"`, that request counts against your rate limits. Billing has no bearing on this: a refusal that is billed and a refusal that is not billed are both counted toward the limits.